**Decision guide: browser-use-demo or the Computer Use Best Practices quickstart**

Two Anthropic quickstarts cover agents that operate a web browser, and they serve different purposes.

**Choose the Browser Automation Demo with Claude** (the `browser-use-demo` directory of the claude-quickstarts repository) when you want to learn how browser automation with Claude and Playwright is built. Its README calls it a deliberately minimal, containerized reference focused on browser-only automation in Docker, working through the DOM, the element structure of a page. A Streamlit interface shows Claude navigating websites, interacting with DOM elements, extracting content and filling forms.

It also suits you if your interest is in DOM-level work. Among the advantages over coordinate-based automation that the README claims is direct DOM manipulation, which provides structured visibility into page elements and their properties and so allows precise interaction with dynamic content, hidden elements and complex web applications. Navigation, text extraction and form completion are built in as web-specific actions.

**Do not choose it** as something to run in production. The README limits it to learning and development purposes.

**Choose the Computer Use Best Practices quickstart** when you are looking for production-readiness patterns, which is where the demo's README sends such readers. That quickstart runs a full GUI agent natively on macOS, combining screenshot-and-click control with a Playwright browser tool, and it pairs with Anthropic's computer-use best-practices guide. It shows common patterns for making computer- and browser-use agents more reliable and cost-effective:

- explicit tool definitions
- image sizing and pruning
- prompt caching
- server-side compaction
- batched tool calls
- a sandboxed shell
- trajectory recording